**Why clients see `otlp` for one signal and `none` for another**

Consider a Claude apps gateway with `listen.public_url` set and one `telemetry.forward_to` destination left at its metrics-only default. Connected Claude Code clients get `otlp` for metrics and `none` for logs and traces. Enabling logs on any single destination changes the logs value to `otlp`. This per-signal choice applies from Claude Code v2.1.265 on the gateway server; earlier versions sent `otlp` for every signal whether or not a destination wanted it. The values arrive in `OTEL_METRICS_EXPORTER`, `OTEL_LOGS_EXPORTER`, and `OTEL_TRACES_EXPORTER`.